Prompt caching on the Claude API is controlled with `cache_control`. The feature offers cache durations and pricing benefits, and it supports pre-warming. Three pitfalls deserve attention during implementation: pre-warming rejects certain things, some changes invalidate the cache, and the timing of concurrent requests matters. Anthropic's prompt caching documentation covers each of these and includes implementation examples.